**We save conversations, replay them from a second account, and sometimes edit the system prompt partway through. Is any of that a problem on Claude Haiku 5.5?**

Both habits need changing. Thinking blocks, the content blocks that carry the model's reasoning, come with two rules on Claude Haiku 5.5.

First, replay each stored conversation containing thinking blocks through the account that produced it, not through a different one.

Second, if your code sends thinking blocks back to the Messages API, keep the conversation append-only. That means `system`, `tools` and earlier `messages` stay unchanged from one request to the next, and new turns are added only at the end. Your mid-conversation system prompt edit breaks this rule.